Claude Fable 5 (`claude-fable-5`) runs safety classifiers, according to Anthropic's announcement of the model. Anthropic describes Claude Fable 5 as a Mythos-class model that it made safe for general use. The announcement covered Claude Mythos 5 as well and listed properties that both models share, such as price and context window size, but it attributed the safety classifiers to Claude Fable 5 by name.